# Worked Example: Which URLs Does endpoint_url Accept?

The `endpoint_url` argument of `anthropic_telemetry_destination`, the OpenTelemetry destination resource in the Anthropic Terraform provider, is the base URL of a collector's OTLP/HTTP endpoint. The candidates below use the placeholder host `gateway.example.com`.

| Candidate | Verdict | Reason |
|---|---|---|
| `https://gateway.example.com` | Valid | It uses `https` and a hostname. |
| `https://gateway.example.com:443` | Valid | A port, if given, must be 443. |
| `https://gateway.example.com/otlp` | Valid | A path prefix is allowed. |
| `http://gateway.example.com` | Invalid | The scheme must be `https`. |
| `https://gateway.example.com:8443` | Invalid | The port is not 443. |
| `https://gateway.example.com?a=1` | Invalid | Query strings are not allowed. |
| `https://gateway.example.com/v1/traces` | Don't use | The API appends `/v1/traces` on delivery. |

An IP address in place of the hostname also breaks the rules, as does a fragment or an embedded username and password. The URL's maximum length is 2,048 characters.

Some collectors take traces on a path other than the per-signal path `/v1/traces`. In that case, also set `traces.endpoint_url`. It is part of the optional `traces` argument, which carries the settings for the traces that the destination receives. Leaving `traces` out gives every setting its default.

Editing the URL later affects the request headers held in the write-only `headers_wo` argument. A change to the scheme, host or port must come with a change to `headers_wo_version` in the same apply, or with a replacement of the resource through `terraform apply -replace`. Without one of these, the API strips all headers from the destination and `header_names` reads back empty. The provider sends the headers again only after `headers_wo_version` changes.